**`/goal` changes in Claude Code 2.1.239**

`/goal` in Claude Code checks in on long-running background work, and version 2.1.239 (August 21, 2026) changed it in two ways. First, repeat check-ins began to back off: one after 30 minutes, the next after 1 hour, and then every 2 hours, replacing the earlier pattern of repeating every 30 minutes. Second, picking a session from the `claude --resume` picker began restoring that session's active goal.